# Inline attachment reading in Claude for Outlook

Inline attachment reading lets Claude for Outlook read `.docx` and `.xlsx` files attached to the open email without the user opening them, in response to prompts like "Summarize the attached memo". PDF attachments are not currently read inline; the user saves the file and uploads it through the sidebar. Reading may fail in Outlook on the web with Chrome or Microsoft Edge at version 137 or earlier, or on Windows with the Microsoft Edge WebView2 Runtime at 137 or earlier. The add-in covers Pro, Max, Team, and Enterprise plans and third-party platforms, not Free.